**Q: My recollection is that the design-system skill in Anthropic's Design plugin counts animation timing as a design token, alongside color and type. Is that correct?**

Yes. Motion, covering durations and easings, is one of six token categories in the design-system skill, which describes design tokens as atomic values that define the visual language. The full list is:

- Colors: brand, semantic and neutral
- Typography: scale, weights and line heights
- Spacing: scale and component padding
- Borders: radius and width
- Shadows: elevation levels
- Motion: durations and easings

The skill belongs to the Design plugin in Anthropic's knowledge-work-plugins GitHub repository.